# How to Identify Calls to the Deprecated MCP Tunnels Endpoints of the Claude API

All nine organization MCP Tunnels endpoints, found in the beta organization part of the Claude API reference, carry a Deprecated mark. Five concern tunnels and their tokens, and four concern tunnel certificates. These steps help you find such calls in an integration and name the token and certificate ones correctly.

**1. Search for the shared prefix.** Look through your code for `/v1/organizations/tunnels`. Each of the nine endpoints starts with this string.

**2. Check the ending for a token action.** A POST whose path ends in `reveal_token` is Reveal Tunnel Token, and a POST ending in `rotate_token` is Rotate Tunnel Token. Here `{tunnel_id}` is the placeholder for a tunnel's identifier.

```
POST /v1/organizations/tunnels/{tunnel_id}/reveal_token
POST /v1/organizations/tunnels/{tunnel_id}/rotate_token
```

**3. If the path stops at `certificates`, read the method.** One path serves two operations. Sent with POST, it is Create Tunnel Certificate. Sent with GET, it is List Tunnel Certificates.

```
POST /v1/organizations/tunnels/{tunnel_id}/certificates
GET /v1/organizations/tunnels/{tunnel_id}/certificates
```

**4. If a certificate identifier follows, look for `archive`.** The placeholder `{certificate_id}` stands for one certificate. A GET that ends at this identifier is Get Tunnel Certificate. A POST that continues to `/archive` is Archive Tunnel Certificate.

```
GET /v1/organizations/tunnels/{tunnel_id}/certificates/{certificate_id}
POST /v1/organizations/tunnels/{tunnel_id}/certificates/{certificate_id}/archive
```

**5. Record each match as deprecated.** Note the method together with the path, because the path alone does not distinguish creating a certificate from listing certificates.